A user who mentions "project memory optimization" or "CLAUDE.md maintenance", or who asks to have CLAUDE.md files checked, audited, updated, improved or fixed, is making the kind of request that one skill in the CLAUDE.md Management plugin is described as handling. That skill is claude-md-improver, in the GitHub repository anthropics/claude-plugins-official. To do the job it lists five tools in its frontmatter, namely Read, Glob, Grep, Bash and Edit.